An architecture firm's agent writes cost-estimate documents inside a throwaway container. Once the job ends and the container exits, the developer has no way to collect the files. The firm self-hosts Claude Managed Agents (beta) with a spawn script, which `ant beta:worker poll --on-work` calls once per work item to launch a sandbox for that session.

The remedy is a host directory for each session, mounted at `/workspace`:

```bash
mkdir -p "/host/outputs/$ANTHROPIC_SESSION_ID"
exec docker run --rm \
  -e ANTHROPIC_SESSION_ID -e ANTHROPIC_WORK_ID \
  -e ANTHROPIC_ENVIRONMENT_ID -e ANTHROPIC_BASE_URL \
  -e ANTHROPIC_WORK_SECRET \
  -v "/host/outputs/$ANTHROPIC_SESSION_ID":/workspace \
  your-image
```

The path `/host/outputs` is only an example, and the firm can pick any host directory. After the sandbox exits, the session's deliverables can be retrieved from that folder. It will hold more than the estimates, because the mount also captures the downloaded `skills/` tree and any intermediate files.